**Claude for Government release 2026.08.28.1: screen reader and keyboard improvements**

Release 2026.08.28.1 of Claude for Government improved screen reader and keyboard support in the Admin Console. Actions such as revoking a key or saving seats began announcing their result. Keyboard focus started returning to the control that the admin had used, where before it was lost. Outside the console, the page that an emailed sign-in link opens also began announcing its result to screen readers.